An engineer who maintains his company's internal Model Context Protocol (MCP) library is asked to support slow jobs by labeling some tools as background tools. He starts estimating how much code that would touch.

MCP proposal SEP-1686 (Tasks, created 2025-10-20) made this assessment of the tool-specific async design in proposal #1391 and rejected it. That design needed more complex capability negotiation and version handling. Servers would have had to filter their tool lists according to client capabilities, and SDKs would have had to manage one invocation pattern for sync tools and another for async tools. The complexity would have rippled through every layer of the implementation stack.

The feature that fits his goal is the task primitive, which augments a request so that its state and result can be queried by task ID. SEP-1686 records the experimental `2025-11-25` design, and the current specification is authoritative.